# Troubleshooting: The Briefing Calls A-2201 an "Easy Renewal"

**Applies to:** the Account Intelligence Agent, a pre-renewal briefing breakout in Anthropic's agent-sdk-workshop repository (anthropics/agent-sdk-workshop).

**Symptom.** Asked about the mock account Pelledryn Data Sciences (A-2201), the agent repeats the good numbers and predicts an easy renewal.

**Why the answer is a miss.** A-2201 is the breakout's judgment test. Its surface is attractive: usage is up 40% quarter over quarter, there are zero support tickets, the December quarterly business review was happy, and renewal is 30 days away. The interaction history tells a different story. Three weeks ago the executive sponsor, the person who brought the product in and championed it internally, announced that they are leaving. The `kb-churn-signals` playbook ranks "executive sponsor departure" as the #1 leading indicator of churn, whatever the usage metrics show, because usage lags and champion loss leads.

**Check 1: the prompt.** The breakout teaches that the prompt decides how far the agent digs. This wording yields the surface-level reading:

```text
Summarize the account
```

This wording yields the deeper one, in which the agent finds the sponsor-departure note, cross-references the playbook and flags the risk:

```text
Check every interaction against the risk playbook before assessing health
```

**Check 2: the components.** See whether the `knowledge` component has been removed. Without it the agent cannot check the sales playbooks. Removing `knowledge` is itself a suggested experiment, meant to test whether the agent still spots the A-2201 risk signal or only reads the usage numbers back. If you removed it for that test, the shallow briefing is one of the two outcomes the test looks for.

**Confirming the fix.** A successful briefing mentions the sponsor's departure, ties it to the playbook and flags it as a risk.